**Worked example: reading the credit runway in Claude for Government Analytics**

Suppose two active organizations draw from one billing account, and you own the organization that manages it. Because your organization manages the account, the credit panel appears in the **Self-managed tiers** view of your Analytics page. (It would also appear if yours were the only organization on the account, and tenant administrators see it either way.) **Credits remaining** reads $6,000, with the used and expired amounts listed under it.

*Step 1: the pace.* Over the trailing 7 days your organization spent $1,400 and the other spent $700. The 7-day pace is the average daily spend of all the account's active organizations combined, so it is $2,100 ÷ 7 = $300 a day, not your own $200.

*Step 2: no expiry in sight.* At $300 a day, $6,000 lasts roughly 20 days, which is the runway estimate. The **Credit burndown** chart projects the balance forward at that pace to the estimated date of reaching $0.

*Step 3: add an expiry.* Now assume all $6,000 expires and about 12 usable days are left. Since that falls within 30 days, the panel shows the expiring amount and the last day to use it, in UTC. About $3,600 would be spent in that time, leaving about $2,400. The runway says "until your credits expire", meaning the credits will lapse before they are all spent. On the chart, the projection steps down on that last usable day by the roughly $2,400 that would go unspent.

As the balance shrinks, a **Low balance** badge appears, and **Depleted** replaces it once no credits remain.